Before a budget meeting, a product manager for a travel chatbot needs to show how much success each model setting buys, and at what price in money and waiting time. A single accuracy number won't settle it.

The `eval-audit-and-sweep` skill from the "Picking the Right Model" workshop at Code with Claude produces this comparison on tau2-bench, where an agent serves a simulated user and passes or fails on the final database state. Run from Claude Code in the `tau2-bench` directory, the skill builds the full model x thinking x effort grid, so each combination of model, extended thinking and effort setting becomes a cell. It runs that grid across multiple trials and produces three comparison plots: pass rate vs output tokens, pass rate vs cost, and pass rate vs latency. The workshop's stated aim is to find the best quality-per-dollar and quality-per-second configuration for a task.